**Copy-paste example: Sept 1–8 token usage for a single workspace**

*My manager wants a day-by-day count for one Claude Platform workspace. Python SDK. Shortest working snippet?*

Call the Usage and Cost Analytics API through the SDK's `beta` namespace, with one-day buckets, and swap in your own workspace ID:

```python
client = anthropic.Anthropic()

rows = client.beta.organization.analytics.usage.list(
    starting_at="2026-09-01T00:00:00Z",
    ending_at="2026-09-08T00:00:00Z",
    time_bucket_width="1d",
    workspace_ids=["wrkspc_01JwQvzr7rXLA5AGx3HKfFUJ"],
    group_by=["workspace_id"],
)

for row in rows:
    print(f"{row.starting_at} {row.group.workspace_id}: {row.usage.total_tokens}")
```

The `starting_at` and `ending_at` arguments span the week, `time_bucket_width="1d"` makes the buckets daily, and `workspace_ids` restricts the results to the workspace you care about. For each row in the loop, `row.starting_at` gives the start time, `row.group.workspace_id` identifies the workspace, and `row.usage.total_tokens` holds the token total.